**Q: Our Greenhouse database has the same person entered twice in places. Am I right that Claude can merge those through the Greenhouse connector?**

You're right. Merging duplicates is one of the candidate and prospect functions that the Claude marketplace listing gives for the official Greenhouse MCP server, which links Claude to a Greenhouse recruiting workspace. In the same area, the listing says Claude can search and update candidates, track their education and employment history, manage tags and attachments, and add notes. It can also work with prospect pools. Tools in this area include `add_candidate_note` and `create_attachment`, and you reach them by describing what you want in plain language.